**Mostly a PHP developer, but I also maintain a C# tool. Where do I find federation management on the Anthropic client in each?**

Both hang it off the client's organization namespace. For Workload Identity Federation (WIF), the PHP SDK uses:

- `$client->organization->serviceAccounts`
- `$client->organization->federation->issuers`
- `$client->organization->federation->rules`

The C# SDK capitalizes each segment, and the Go SDK uses the very same names:

- `client.Organization.ServiceAccounts`
- `client.Organization.Federation.Issuers`
- `client.Organization.Federation.Rules`

Service accounts are the non-human identities that federated tokens act as, issuers register OIDC identity providers, and rules bind an issuer to a service account. These map to Claude Admin API endpoints under `https://api.anthropic.com/v1/organizations/`, which take an `org:admin` OAuth token and don't accept Admin API keys.